# Change request template: new certificate option for a Claude Enterprise MCP tunnel

Fill in each field before scheduling the work. The notes explain what a reviewer looks for.

**Method.** Write "replacement install". A tunnel gets a different certificate option when a second install, set up with that option, replaces the one that is running.

**Blocking work.** State whether a CA (certificate authority) replacement is under way on this tunnel. If one is unfinished, the request waits until it is complete.

**Traffic during the overlap.** Acknowledge two effects of having both installs connected. Any request can arrive at either install, the old or the new. Both installs also count toward the tunnel limits.

**Plan for adding the second install.** List four steps, in this order:

1. Keep the tunnel within three tunnel clients, meaning pods and hosts across all installs.
2. Pick another install name and a new working directory.
3. Check whether the first install has to be removed early. This step is skipped unless all of its conditions hold.
4. Set up the second install.

**Scope of step 4.** Name the setup to be followed, Helm or Docker Compose, and confirm that it will be run from start to end. The path to follow is the one for another install of an existing tunnel. Record the two inputs that it needs: the new certificate option and, on Helm, any `gateway.replicaCount` chosen in step 1.

**Reasons to return a request.** A reviewer sends it back when a CA replacement is still open, when setup is planned before the client count is settled, or when only part of the setup is scheduled.